The owner of a twelve-person translation agency hears that several staff want to connect their timesheets to Claude. His question is practical: could a junior translator ask Claude for a colleague's hours, or for amounts that only managers normally see?

The listing for the Harvest plugin in the Claude marketplace addresses this directly. The plugin acts as the signed-in person, and it only sees or changes what that person's Harvest role and permissions allow. As a result, a member cannot read another member's time, and cannot read a money figure that their role hides. The limit covers changes as well as reading. For the agency, each translator's reach through Claude is set by the role and permissions that person already has in Harvest.